**Is there one general pattern behind the Zoom Video SDK for Web, or does every feature work differently?**

There is one pattern. The video-sdk/web skill of the partner-built Zoom plugin (anthropics/knowledge-work-plugins) calls it a universal formula: Create Client → Init → Join → Get Stream → Use. The skill says that once you understand it, you can implement any feature. With a client already created, the later steps look like this:

```javascript
await client.init('en-US', 'Global', {
  patchJsMedia: true,
  webrtc: true  // Enable WebRTC mode
});
await client.join(topic, signature, userName, password);
const stream = client.getMediaStream();
await stream.startVideo();
```

The order matters. If `getMediaStream()` returns undefined, the skill's fix is to call it after `join()` completes. The `webrtc: true` option in this example turns on WebRTC mode.